**Q: Got a subscription number. Zoom Commerce endpoint for its details?**

Use `GET /commerce/subscriptions/{subscriptionNumber}`, whose operation ID is `getSubscriptionDetails`. You put the subscription number into the `{subscriptionNumber}` path segment, and the call returns the details for that subscription. Against the Zoom Commerce API base URL, the template looks like this:

```
GET https://api.zoom.us/v2/commerce/subscriptions/{subscriptionNumber}
```

The partner-built Zoom plugin in the anthropics/knowledge-work-plugins repository lists this operation under the Subscription tag of its Commerce reference, `commerce.md`, with the summary "Gets subscription details for a given subscription number". Confirm the required scopes on the Zoom API Hub page for the operation before implementing it.